`bedrock::Auth::ApiKey` in the Anthropic Rust SDK carries a bearer token for Claude on Amazon Bedrock. Pass it to `.auth(...)` on `bedrock::ClientBuilder::from_env()`, choose a region with `.region(...)`, and finish with `.build()?`. For Claude models numbered 4.6 or lower, the builder also requires a default `anthropic-version` header whose value is `bedrock-2023-05-31`.

```rust
use anthropic::platforms::bedrock;

#[tokio::main]
async fn main() -> anthropic::Result<()> {
    let client = bedrock::ClientBuilder::from_env()
        .auth(bedrock::Auth::ApiKey("your-bearer-token".into()))
        .region("us-west-2")
        // Required for models numbered 4.6 or lower
        .default_header("anthropic-version", "bedrock-2023-05-31")
        .build()?;
    Ok(())
}
```